**Refreshing the cache while a remote job drags on**

A job on another system can run past the point where the prompt cache expires, and the request that finally carries its result then finds nothing cached. On the Claude Messages API with async tools (tools answered as `"running"` now and completed later), the remedy is a timely resend. Repeat the previous request, meaning the one that produced Claude's call to the wait tool, before the cache runs out. The parameter that makes it a cache-keeping resend is `max_tokens: 0`, which certain kinds of request are not able to use.